**Migration notes for Zoom Phone in the Zoom plugin**

Among the partner-built plugins in the anthropics/knowledge-work-plugins GitHub repository is the Zoom plugin, which helps Claude users plan, build and debug Zoom integrations. Inside its phone skill, the reference file `deprecations-and-migrations.md` records when legacy Zoom Phone features are deprecated, maps older API endpoints and webhook events to newer ones, and sets out a strategy for staying compatible.

Two of its dates concern version 1 (v1) of the call log features. The file, which states that its timeline was extracted from the docs, puts full deprecation of the legacy Call Logs API (v1) at April 2026. For the legacy Call Log webhooks (v1) it gives May 2026.

The webhook map tells a developer where events named for call logs lead. Two of its entries are completion events that differ only in which party they name. For the callee, the called party, `phone.callee_call_log_completed` is succeeded by `phone.callee_call_history_completed`, which is in turn succeeded by `phone.callee_call_element_completed`. For the caller, the sequence is `phone.caller_call_log_completed`, then `phone.caller_call_history_completed`, then `phone.caller_call_element_completed`.

The later names in those sequences, call history and call element, reappear in the file's advice on storage. Its compatibility strategy recommends that an integration standardize the fields it stores as these three:

- `call_id`
- `call_history_uuid`
- `call_element_id`

None of the three recommended fields is named for a call log. One identifies by call, one by call history and one by call element.